During code review at a furniture retailer, a senior engineer finds that a teammate has pasted a Zoom signing secret into the Android app so the phone can sign its own meeting requests. The teammate says it saves building a backend step, and she wants written guidance to cite.

She finds it in the Zoom plugin in Anthropic's knowledge-work-plugins GitHub repository. The notes of its Android Meeting SDK environment variables reference give two rules: "Generate signatures server-side only" and "Keep mobile client as consumer of short-lived tokens, not secret holder."

The variable table agrees, describing `ZOOM_SDK_SECRET` as the server-side signing secret. The fix is to take that secret out of the app, keep it on the server, and generate Meeting SDK signatures there. The Android client then receives short-lived tokens and uses them, holding no secret of its own.